Nothing is sent for e-signature without explicit confirmation: that condition is part of how the Paperform plugin for Claude handles signing requests such as "get this contract signed" or "send this for signature". The document is first prepared in Papersign from a template, and it goes out only once the user has explicitly confirmed. The skill behind this is send-for-signature.